**Q: Which advertising rules is the marketing-claims-review skill supposed to check before it clears copy, and what happens when it can't confirm one?**

Before clearing copy, the marketing-claims-review skill in the product-legal plugin of Anthropic's claude-for-legal repository tells Claude to research the currently operative advertising and substantiation standards for the applicable jurisdictions and media. Its examples are the FTC, NAD, state UDAP regimes, sector regulators for healthcare, financial and children's products, and platform-specific policies. Claude is told to cite primary sources with pinpoint references. Where the current standard cannot be verified, the instruction is to flag the point for attorney verification and not to state a rule that has not been confirmed.